**Q: If the server can't parse one of my skill files, I assume the plugin just gets the default rating of `contained`?**

It doesn't. In the Plugins API for Claude Enterprise organizations, `reach` is the classification of how far a Plugin's served version reaches, and `contained` is ruled out when a relevant file can't be checked. The rule covers the frontmatter or text of a skill, a command, or any other Markdown file that could change the value. When that content could not be read, or was past a size limit, the version comes back as `null` (not classified) or `privileged`. It can also be `remote`, provided something else in the version, such as a declared MCP server, makes it `remote`.